Kwame, a freelance web developer, has just added a plugin for tidying the memory file he keeps for Claude. Now he is unsure what to type so that his request matches what the tool is meant for.

The plugin is Claude Md Composer, and its skill, `claude-md-composer`, answers this in its own description. It says to use the skill when the user says phrases such as "audit my CLAUDE.md", "my CLAUDE.md is too long", "compose a CLAUDE.md", or "refactor CLAUDE.md". These phrases line up with the skill's work of auditing, composing, and refactoring CLAUDE.md files so they stay under the token budget. For the bloated file on an old client site, Kwame can say "my CLAUDE.md is too long". On a new job that has no file yet, "compose a CLAUDE.md" fits.